Denise runs IT for a state transportation agency. She made a colleague the owner of the engineering organization last week, and he now asks why he can't create new organizations or set up sign-in for the whole agency. She had assumed that ownership covered it.

In Claude for Government, tenant-level access comes from a membership list of its own, called tenant administrators, which is kept apart from the roles people hold inside organizations. Making her colleague an organization owner did not place him on that list. To give him tenant-wide access, Denise has to add him on the Admins page of the tenant admin portal. The separation also runs the other way: someone she adds as a tenant administrator does not become the owner of any organization through that step.